Kenji inherited a Ruby travel-booking agent whose settings already include a rule for condensing long histories. He adds his own call to summarize at a moment he picks, and the script stops with an `ArgumentError`.

The two settings conflict in the Anthropic Ruby SDK's beta tool runner. `#compact_before_next_turn`, used with `betas: ["compact-2026-09-04"]`, schedules a compaction that replaces the messages with a summary. It raises an `ArgumentError` if the runner's `context_management` param has a `compact_*` edit. The reverse order fails as well: adding such an edit while a compaction is pending raises the same error.

To schedule compactions himself, Kenji removes the `compact_*` edit from `context_management` before calling the method. He can see the runner's current parameters with `puts runner.params`. A `context_management` value without such an edit is simply left out of the compaction request and sent again afterwards.